`chat_metrics`, `claude_code_metrics`, `cowork_metrics`, `office_metrics` and `chat_cowork_unified_metrics` are nested objects in a row from the Claude API's Get Skill Usage endpoint, `GET /v1/organizations/analytics/skills`. Each one breaks a skill's usage out for a product surface. The last of the five covers Chat and Cowork unified, meaning Cowork's features inside claude.ai chat, and it is omitted from the response where Chat and Cowork unified is not available. The endpoint requires a Claude Enterprise plan and an API key with the `read:analytics` scope.